**`session.` event types in Managed Agents**

The `session.` prefix belongs to twelve event types in Managed Agents sessions, a beta feature of the Claude API: `session.error`, `session.updated`, `session.usage`, `session.status_running`, `session.status_idle`, `session.status_rescheduled`, `session.status_terminated`, `session.thread_created`, `session.thread_status_running`, `session.thread_status_idle`, `session.thread_status_rescheduled` and `session.thread_status_terminated`. All twelve are accepted by the `types[]` query parameter of List Events, `GET /v1/sessions/{session_id}/events`, which filters on an event's `type` field.